**Q: Where do I find Claude Academy, and who's it for?**

Claude Academy is at academy.claude.com, and it can also be reached through the "Learn more" tab in the Claude profile menu. Anthropic's August 20, 2026 launch post said it serves both individuals using AI in their day to day and leaders driving organizational transformation, with tools for learning to apply AI effectively and safely. Claude Academy recommends courses based on a learner's areas of interest and completed learning, and it tracks course completion and badges.